**Checking a subclass of AnthropicClient in review**

Two constructors matter when reviewing a class derived from `AnthropicClient` in the Anthropic SDK for C#: the public one and the private one called by `WithOptions`. Each must set both `BackendAdaptationHandler` and `OpenTelemetrySource`. The `WithOptions` override has to hand back a new object of that same class carrying the same credentials, and the class needs this as well:

```csharp
ShouldAutoResolveCredentials => false
```

Such a class is called a platform client, and `REVIEW.md` in anthropics/anthropic-sdk-csharp makes any missing piece an Important finding.